**Where in anthropics/claude-code-playground would I find hook examples, and should I treat them as Anthropic's official way to do it?**

Look in the `claude-code/hooks/` directory of that GitHub repository. It is set aside for Claude Code hook examples, and the layout gives every hook a folder of its own. As for treating them as official guidance, no. The Claude Code setups in anthropics/claude-code-playground show how people on the team actually configure the tool, and the repository describes them as "personal setups shared as-is, not recommendations." That caveat covers the hook examples just as it covers the `CLAUDE.md` files, `settings.json` examples, workflows and mods in the sibling directories. For an explanation of how hooks work, the hooks README sends readers to the Claude Code hooks documentation at docs.claude.com.